For the `anthropic` crate, SemVer means semantic versioning in the form that Cargo, Rust's package manager, defines at https://doc.rust-lang.org/cargo/reference/semver.html. The Anthropic Rust SDK follows that definition when it numbers its releases. One warning goes with it: the SDK is in beta, and until version 1.0 a minor release can include breaking changes. Code that calls the Claude API through the SDK may therefore need edits after such an upgrade.